An agricultural software firm has several workspaces for its crop-advice tools on Claude Platform. A developer preparing to connect the firm's own encryption key fills out a change ticket and lists the side effects as "encryption only." A reviewer asks whether anything else gets switched on, and how widely.

Something else can. The change is customer-managed encryption keys (CMEK), which has Anthropic encrypt certain data at rest using a key held in the customer's AWS KMS, Google Cloud KMS, or Azure Key Vault. Attaching such a key can turn on a separate feature, Access Transparency, and the scope can be either the whole organization or one workspace. The ticket should list Access Transparency as a possible side effect, and the developer should find out which scope applies before going ahead, because the attached key can't later be removed or replaced.